**We finally got the sandbox running on our SSH host, and now Claude Code runs Bash commands without asking, despite our ask rule. Why would a sandbox mean fewer prompts?**

Check the host for `sandbox.autoAllowBashIfSandboxed`. Where a sandbox starts that didn't run before, a `true` for this Claude Code setting takes effect, whether it sits in a user's, a project's, or a local settings file on the host. Outside Auto mode, sandboxed Bash commands then run without a prompt, even past an ask rule for all of Bash.

Administrators who require a sandbox for Claude Desktop SSH remote sessions should look through those settings files on each host before the sandbox begins to start there.